**Organization settings keep plugins private**

Organization settings on claude.ai let a Team or Enterprise organization add its own plugin to members' accounts, and any plugin added this way stays private to that organization. Adding it there does not create a public listing. Public listing is a separate step, done by publishing the plugin to the directory.